Versions of a memory outlive the memory itself on the Claude API. Every version stays for at least the version retention period after it was written, unless the whole memory store is deleted. During that retention, List Memory Versions continues to return the versions, even for a memory already removed with the beta Delete a Memory endpoint, because that endpoint leaves versions untouched.